**Polling jobs that run for hours: the gap SEP-1686 left open**

When an operation takes hours or more, a client that polls continuously for its status becomes impractical. The Model Context Protocol (MCP) tasks proposal of 2025-10-20 acknowledged this limit while still building its design around polling driven by the client. Its suggested remedy, server-initiated push notifications about task state changes, appeared in SEP-1686 only as something later work could introduce. That proposal reflects the design at acceptance, so any later protocol change has to be looked up in the current MCP specification.